Kenji ran `dotnet new console`, pasted in the startup code for a weather server meant for Claude for Desktop, and realized he had not installed any of the libraries that the code refers to.

The C# version of the Model Context Protocol (MCP) quickstart server needs two NuGet packages, added after the project is created. One is the Model Context Protocol SDK, used to create the MCP server. The other is .NET Hosting. From the project directory, Kenji runs:

```bash
# Add the Model Context Protocol SDK NuGet package
dotnet add package ModelContextProtocol
# Add the .NET Hosting NuGet package
dotnet add package Microsoft.Extensions.Hosting
```

The package names are `ModelContextProtocol` and `Microsoft.Extensions.Hosting`, the same names that appear in the `using` directives of the server's `Program.cs`. The project requires the .NET 10 SDK or higher.